**Q: Our Claude apps gateway runs on GKE today and may move to Cloud Run. Do I need to mount a service account key for the Agent Platform upstream on either?**

No key file is needed on either platform. For a `vertex` upstream (Google Cloud's Agent Platform), `auth: {}` in `gateway.yaml` picks up the credentials once the platform is set up.

On GKE with Workload Identity, bind a GCP service account to the gateway's Kubernetes service account (KSA), then annotate the KSA:

```yaml
iam.gke.io/gcp-service-account: claude-gateway@<proj>.iam.gserviceaccount.com
```

On Cloud Run or GCE, set the service's service account to one that has `roles/aiplatform.user`. The empty `auth` block stays the same in both cases, so the move doesn't require changing it.